**Tool reference: the freee plugin in the Claude marketplace**

Thirteen tools come with the freee plugin, which links freee's products to Claude so that data in them can be drafted, registered and analyzed in conversation. The tool names below appear in the plugin's entry at claude.com/marketplace/plugins/freee-connector, and they are sorted here by how they are named.

*Six tools share the `freee_api_` prefix:*

- `freee_api_get`
- `freee_api_post`
- `freee_api_put`
- `freee_api_patch`
- `freee_api_delete`
- `freee_api_list_paths`

*Seven tools fall outside that prefix.* Three of them have "company" or "companies" in their names:

- `freee_list_companies`
- `freee_get_current_company`
- `freee_set_current_company`

Two others contain "auth":

- `freee_auth_status`
- `freee_clear_auth`

The last two are `freee_current_user` and `freee_server_info`. Adding the six prefixed tools to these seven gives the total of 13.

*A caution accompanies the tool list.* The marketplace entry states: "Only use plugins from developers you trust." It gives the reason directly afterward. Anthropic does not control which tools developers make available, and it cannot verify that the tools will work as intended or that they won't change.